# Code review: a citation renderer for the Claude API in Python

The function under review formats responses from the Claude API citations feature, in which text blocks carry citation objects pointing back to the documents supplied in the request. The submitted loop:

```python
n = 1
for content in response.content:
    for citation in content.citations:
        print(f"[{n}] {citation.cited_text}")
        n += 1
```

**Guard the attribute.** The loop assumes every block has citations, yet a response with citations enabled also contains uncited text blocks. The Claude Cookbook's visualizer checks `hasattr(content, "citations") and content.citations` first and passes the other blocks through as ordinary text.

**Order the citations.** Citation formats differ by document type (plain text, PDF, custom content), so no single start field is available everywhere. The Cookbook probes for `start_char_index`, then `start_page_number`, then `start_block_index`, and returns 0 when none exists.

**Clean the quote.** A `cited_text` value can contain line breaks. Swap `\n` and `\r` for spaces, then squeeze runs of spaces down to one.

**Stop renumbering repeats.** Incrementing the counter each time gives a passage cited twice two different numbers. Keying on title plus text lets it keep one.

Suggested revision:

```python
def get_sort_key(citation):
    if hasattr(citation, "start_char_index"):
        return citation.start_char_index
    elif hasattr(citation, "start_page_number"):
        return citation.start_page_number
    elif hasattr(citation, "start_block_index"):
        return citation.start_block_index
    return 0

citations_dict = {}
for content in response.content:
    if content.type == "text":
        if hasattr(content, "citations") and content.citations:
            for citation in sorted(content.citations, key=get_sort_key):
                doc_title = citation.document_title
                cited_text = citation.cited_text.replace("\n", " ").replace("\r", " ")
                cited_text = " ".join(cited_text.split())
                citation_key = f"{doc_title}:{cited_text}"
                if citation_key not in citations_dict:
                    citations_dict[citation_key] = len(citations_dict) + 1
```

Notice the sequence in the last lines: the text is normalized before `citation_key` is built, so the key holds the cleaned quote.